Three identical brackets came off the machines at a 3D-printing farm when the agent had ordered one. The client starts a print for every call ID in every "waiting" notice.

In a Claude Managed Agents (beta) session with async tools, the agent can keep working while a call waits, and several `session.status_idle` events can list the same call in `stop_reason.event_ids`. Each call should run only once, so track the calls you have executed. It's also best to answer each call when its own event arrives, since the idle event can come late or never. In Python, with `call_tool` as your own function:

```python
executed = set()

with client.beta.sessions.events.stream(session.id) as stream:
    for event in stream:
        if event.type == "agent.custom_tool_use" and event.evaluated_permission == "allow":
            if event.id in executed:
                continue
            executed.add(event.id)
            client.beta.sessions.events.send(
                session.id,
                events=[
                    {
                        "type": "user.custom_tool_result",
                        "custom_tool_use_id": event.id,
                        "content": [
                            {"type": "text", "text": call_tool(event.name, event.input)}
                        ],
                    },
                ],
            )
```

This sketch covers allowed calls only.